When Anthropic has verified the identity of a plugin's developer, the Claude marketplace shows the developer tier Verified on that plugin's page. One plugin that carries this tier, and that is filed in both the Code category and the Databases category, supplies skills for the Handsontable DataGrid component and the HyperFormula calculation engine. Its name is Handsontable Skills.